**Dating a market cap figure**

A market capitalization in an earnings preview is tied to the day it was fetched, which may not be the day on the report. That day is read from the `retrieval_date` column of `/tmp/earnings-preview/peer-market-caps.csv`, and any gap between it and the report date is disclosed in the appendix. The requirement is named Market Cap Date-Stamp and appears in `earnings-preview-single`, a skill for Claude in the S&P Global plugin within the anthropics/financial-services repository.